**Add simulator…**, found in the device list of the iOS Simulator pane in Claude Code Desktop, creates iOS simulators only. It can't make an Apple TV or Apple Vision Pro simulator, even though the pane (public beta, macOS) can test tvOS and visionOS apps on them with Claude Desktop v18.35363.0 or later. Create those simulators with Apple's tools instead: use Device Hub on Xcode 27, or **Window > Devices and Simulators** on Xcode 26 and earlier.